**Q: Anthropic hasn't authorized us to use a data-retention-required model under Legacy ZDR. Where else can I send those calls, and what's the catch with each option?**

From the unauthorized Legacy ZDR (Zero Data Retention) workspace, the requests will fail, so use a different kind of workspace. There are two choices.

1. **A workspace on Enterprise Frontier Safeguards (EFS).** EFS is in beta and open to eligible organizations. Anthropic doesn't retain the prompts and responses of Messages API requests there, and Sealed Safety Data is written to storage that you own.
2. **A workspace on Anthropic-managed storage.** The requests work, but Anthropic stores encrypted copies of your prompts and responses.